Three kinds of GitHub Actions runs happen in a bike-rental app's repository: pushes to branches, pull request checks, and deployments gated by an environment. The developer wants to tell them apart before any of them reaches the Claude API, and is tempted to add a hand-written label to each job.

GitHub already supplies that label. In Workload Identity Federation (WIF), a run exchanges a GitHub-signed identity token for a short-lived Anthropic access token. The identity token's `sub` claim encodes both the repository and what triggered the run:

| Trigger | Form of `sub` |
|---|---|
| Push to a branch | `repo:<owner>/<repo>:ref:refs/heads/<branch>` |
| Pull-request run | `repo:<owner>/<repo>:pull_request` |
| Environment-gated deployment | `repo:<owner>/<repo>:environment:<name>` |

A push to `main` in `your-org/your-repo` therefore yields `repo:your-org/your-repo:ref:refs/heads/main`. An Anthropic federation rule, which determines the runs that can authenticate, matches against this claim.